Halfway through a database migration, Ifeoma wanted to leave her terminal. She had been running Claude Code on a remote server, using only Amazon Bedrock, and had begun pasting pieces of the conversation into Claude Desktop to carry on there.

Her company runs a third-party (3P) deployment, so a command covered this. Claude Desktop v6.28899.6 (2026-11-20) added `/resume` in a new SSH session on Amazon Bedrock, to continue a Bedrock-only Claude Code terminal session on the host. Ifeoma opens a new SSH session to that server in Code and types:

```
/resume
```

The terminal session is copied to her computer. The addition was listed for third-party deployments, and it covers terminal sessions that are Bedrock-only.